# Client-side rejections from the Claude API: a textbook passage

A 4xx status from the Claude API points at the request or at the account behind it. The Anthropic SDKs for Java, PHP and Ruby give most of these statuses a class of their own.

Two statuses concern access. A 401 means a problem with the credential in most cases, and a 403 means that the API key lacks permission for the resource. The 401 class is the one whose name differs most: `UnauthorizedException` in Java, `AuthenticationException` in PHP and `AuthenticationError` in Ruby. For 403, Java and PHP share `PermissionDeniedException`, and Ruby uses `PermissionDeniedError`.

Five more statuses have matching names. Java and PHP raise `BadRequestException` (400), `NotFoundException` (404), `ConflictException` (409), `ContentTooLargeException` (413) and `UnprocessableEntityException` (422). Ruby ends each name in `Error`: `BadRequestError`, `NotFoundError`, `ConflictError`, `ContentTooLargeError` and `UnprocessableEntityError`. A request above 128 MB to the first-party Messages API, for instance, produces the 413 class.

The 402 billing error is a gap in this scheme. None of the three SDKs has a class for it, so the program catches the general class and inspects the number: `statusCode()` on Java's `AnthropicServiceException`, `status` on PHP's `APIStatusException`, or `status` on Ruby's `APIStatusError`.

The Rust SDK reaches whole ranges through match guards. A failed call returns a `CallError`, and an error response is its `Api` variant:

```rust
match &err {
    CallError::Api(error) if error.is_client_error() => "4xx",
    CallError::Api(error) if error.is_server_error() => "5xx",
    _ => "other",
}
```

The second arm covers 500, 504, 529 and every other 5xx. A single status is matched through `error.kind()` and an `ApiErrorKind` variant, and through `error.status()` when no variant exists.